**Annotated code: a Python request to a private wiki server through an MCP tunnel**

The snippet below uses the Anthropic Python SDK to let Claude Opus 5.6 (`claude-opus-5-6`) use a private Model Context Protocol (MCP) server. The server sits behind an MCP tunnel, which connects a Claude Platform workspace to MCP servers in your network.

```python
client = anthropic.Anthropic()

response = client.beta.messages.create(
    model="claude-opus-5-6",
    max_tokens=1000,
    messages=[{"role": "user", "content": "Find the wiki page about release dates."}],
    mcp_servers=[
        {
            "type": "url",
            "url": "https://wiki.YOUR_TUNNEL_DOMAIN_HERE/mcp",
            "name": "wiki",
        }
    ],
    tools=[{"type": "mcp_toolset", "mcp_server_name": "wiki"}],
    betas=["mcp-client-2025-11-20"],
)

print(response)
```

**`model`.** MCP tunnels cover all models. Changing this string leaves the feature's status where it was, because research preview is the sole status that tunnels have, on every model and on both the Messages API and Claude Managed Agents.

**`mcp_servers` and `tools`.** These follow the standard format of the MCP connector, which is the Messages API's route to remote MCP servers, tunneled ones included. The `url` is the only tunnel-specific part. Its host has the form `<subdomain>.<your-tunnel-domain>`, and its path depends on the upstream server; `/mcp` is where FastMCP's `streamable-http` transport serves.

**`betas`.** A beta header is required for this call. The earliest-dated option, `mcp-client-2025-11-20`, fulfills the rule, and so would `mcp-client-2026-09-15` or `mcp-client-2026-11-21`. The list holds one entry on purpose, since the three values are alternatives and one is enough.

**What the code doesn't show.** Send the request in the workspace where the tunnel was created. The tunnel does not authenticate to the upstream server, so a server that needs OAuth or a bearer token gets it the same way as any other MCP server. Research preview means there is no uptime, support or continuity commitment, and Anthropic may modify or discontinue MCP tunnels at any time.